**Listing effective spend limits for an organization in Python**

Effective spend limits have their own endpoint, GET /v1/organizations/spend_limits/effective, nested below the main spend limits path. What comes back is a `SyncPageCursor` whose items are `BetaSpendSummary` objects, not `BetaSpendLimit` objects. A Python program using Anthropic's SDK reaches this endpoint through the beta namespace by adding `effective` after `spend_limits`, giving `client.beta.organization.spend_limits.effective.list(**params)`.

```python
summaries = client.beta.organization.spend_limits.effective.list(**params)
```